"What can I make without filing a ticket?" asks a programmer at a dental-supply wholesaler who is prototyping a catalog search helper. On Claude Platform he has the organization developer role and is a member of one project workspace.

That role lets him create a personal Developer API key, one that acts as him, scoped to the whole organization. He can also create a personal key scoped to a workspace he's a member of, which covers his project workspace.

The default workspace is a special case. It has no member list, so organization developers and admins can create personal keys and workspace keys there. Workspace keys are legacy, which makes a personal key the better pick for a new prototype.

A service account key is out of his reach, since only organization admins create those. An admin can also turn key creation off.